**Decision Guide: Matching a Hiring Question to a Deel Plugin Tool**

The Deel plugin for Claude, listed in the Claude marketplace, includes tools for calculations, contracts, visas and compliance documents. This guide pairs common needs with the tool whose name fits. EOR in a tool name stands for employer of record.

**If the question is about money, there are four calculation tools.**

- The cost of employment: `calculate_employment_cost`
- That cost across several countries: `calculate_employment_cost_for_multiple_countries`
- Hiring through an EOR compared with hiring through an entity: `calculate_eor_versus_entity_hiring_costs`
- A worker's take-home pay: `calculate_take_home_pay`

**If the task involves a contract, the choice depends on whether one exists yet.**

- To make a new contract: `create_a_new_contract`
- To make an EOR contract: `create_contract_for_eor`
- To change an existing contract: `amend_contract`
- To look up when a contract's payments fall: `get_contract_payment_dates`

**If the subject is a visa or a compliance document, three tools apply.**

- A visa requirement: `check_visa_requirement`
- A template for an employee compliance document: `download_employee_compliance_document_template`
- A compliance document that has been submitted: `download_submitted_compliance_document`

Two distinctions help in choosing. EOR appears in both a calculation tool and a contract tool, and their verbs differ: `calculate_eor_versus_entity_hiring_costs` calculates a cost comparison, whereas `create_contract_for_eor` creates a contract. The two download tools differ in their object, since one names a template and the other names a submitted document.